A heating contractor keeps telling customers that the filter they need is out, while boxes of other parts crowd his storeroom. He has no idea what to ask an assistant for, only that something is off.

Anthropic's Small Business plugin includes a skill named inventory-planner that is meant for whenever stock comes up. Plain requests fit it: "what do I need to reorder," "am I going to run out," "how much cash is sitting in the warehouse," "what is not moving," or "draft a PO for my supplier." A PO is a purchase order.

The skill's premise is that stock is cash the owner already spent. Two things go wrong with it: running out of the item customers came for, and sitting on goods nobody wants. Both are visible in the sales history well before they become a problem, so the skill reads that history for them.